**Running a desktop driver with `toolRunner` (TypeScript)**

`client.beta.messages.toolRunner` runs the agentic loop for a beta computer use driver in Anthropic's TypeScript SDK. Construct your `BetaAbstractComputerToolset20260801` subclass, here `MyDesktop`, with a `confirm` callback, which is required because it implements `type` and `key`. This callback asks a person before every call through `askUser`, your own function; `display` is your desktop wrapper. Pass the driver in `tools`, iterate, and close it in `finally`.

```typescript
const client = new Anthropic();
const desktop = new MyDesktop(display, {
  confirm: (ctx) => askUser(`Allow the "${ctx.member}" tool?`)
});
try {
  const runner = client.beta.messages.toolRunner({
    model: "claude-opus-5-6",
    max_tokens: 1024,
    tools: [desktop],
    messages: [{ role: "user", content: "Open the calculator and compute 17 * 23." }]
  });
  for await (const message of runner) {
    console.log(message);
  }
} finally {
  await desktop.close();
}
```